**Do I need a paid plan for dictation on Claude Mobile?**

*I'm on the Free plan and assumed that speaking my prompts on my phone was a paid perk. Do I have to upgrade to Pro first?*

No upgrade is needed. Dictation, which lets you speak a prompt in Claude for iOS or Claude for Android and have it converted to text, is open to all Claude users. That covers the Free, Pro, Max, Ultra, Team, and Enterprise plans, so your Free account has it just as a Team or Enterprise account does. The one qualifier concerns language, not plan: dictation in any language besides English is in beta.